# Troubleshooting: Claude Fable 5 stops or winds down late in a long session

Two rare behaviors can interrupt long Claude Fable 5 sessions, and each has its own fix.

## Symptom A: it announces an action and ends the turn

Deep into a session, Claude Fable 5 occasionally writes something like "I'll now run X" and finishes without making the tool call. A variant is asking for permission although it already has what it needs.

**With a person present:** reply "continue" or "go ahead and do it end to end". A checkpoint instruction, meaning a prompt that defines when pausing is appropriate, also helps. It can limit pauses to destructive or irreversible actions, real scope changes, and input only the user can give.

**In an autonomous pipeline:** add a system reminder that tells the model:

- The user is not watching and cannot answer mid-task, so a question like "Shall I…?" blocks the work.
- Reversible actions that follow from the original request go ahead without asking.
- Before ending a turn, it checks its last paragraph. If that is a plan, analysis, question, list of next steps or promise, it does the work now with tool calls.
- The turn ends only on completion, or when blocked on input that only the user can provide.

## Symptom B: it worries about running out of room

In very long sessions, Claude Fable 5 occasionally proposes a new session, offers to summarize and hand off, or trims its own work.

**Most common trigger:** the harness (the application code running the agent) shows the model a countdown of remaining tokens.

**Fix:** keep explicit context-budget counts away from the model where possible. If they must be shown, add:

```text
You have ample context remaining. Do not stop, summarize, or suggest a new session on account of context limits. Continue the work.
```